**Q: How would Claude tell that one of my connected tools is being throttled during an Enterprise Search query?**

The source-management skill in Anthropic's Enterprise Search plugin notes that MCP sources, the connected tools such as chat or email, may have rate limits. According to the skill, rate-limit responses typically appear in three forms. One is an HTTP 429 response. Another is an error message mentioning "rate limit", "too many requests" or "quota exceeded". The third is a throttled or delayed response. An email search that returns an error mentioning "quota exceeded", for example, fits the second form.